Subtitles for a film festival arrive with timing errors, so a developer attaches each subtitle file to an agent session and instructs the agent to correct it in place. The save fails every time.

That is expected in Claude Managed Agents (beta). Anything attached to a session as a `type: "file"` resource is mounted read-only under `/mnt/session/uploads/`, so the agent can read the original but writes its modified version to a new path.

The agent's working directory defaults to `/workspace`. For a corrected file that the festival's application has to fetch, the destination is `/mnt/session/outputs/`, which the Files API captures automatically in cloud containers; self-hosted sandboxes lack that directory. A workable instruction reads: "Read /mnt/session/uploads/film.srt, fix the timings, and save the result as /mnt/session/outputs/film.srt." Creating the output requires the `write` tool or `bash` to be enabled.